A team works in Claude Code and wants Claude to act on an internal system, but nobody has written a command line tool (CLI) for it, so Claude Code has no terminal command to run. The team should give Claude tools through the Model Context Protocol by building an MCP server. Running it locally on a person's computer and hosting it remotely on the internet are both valid options here.